**Q: How do I bake Claude Code plugins into a container image so they aren't cloned again at startup?**

Bundle a pre-populated plugins directory into the image and point `CLAUDE_CODE_PLUGIN_SEED_DIR` at it. Such a directory is called a seed directory, and it is read-only. At startup, Claude Code registers marketplaces from the seed directories and uses the pre-cached plugins without re-cloning them.

```bash
export CLAUDE_CODE_PLUGIN_SEED_DIR="/opt/claude-seed"
claude
```

The environment variable accepts one path or several. Separate multiple seed directories with `:` on Unix, as in `/opt/seed-base:/opt/seed-team`, or with `;` on Windows. If you set it under `env` in `settings.json`, write absolute paths, because no shell expands `~` or `$HOME` there.